`client.beta.sessions.events.stream` supplies the events that a Python client for Claude Managed Agents (beta) iterates over. The client opens the stream, sends its first `user.message` afterwards (through a `send_message` helper here), and dispatches on `event.type`:

```python
with client.beta.sessions.events.stream(session_id) as stream:
    send_message("Deploy main to staging.")
    for event in stream:
        match event.type:
            case "agent.message":
                for block in event.content:
                    if block.type == "text":
                        print(block.text)
```

An `agent.message` event holds `content` blocks, and those of type `"text"` carry the agent's words in `block.text`.